When a screenplay-collaboration tool's chat grows long, it makes a separate Claude API call to condense earlier scenes. That call uses a shorter system prompt and omits the tools, and it never reads anything from the main conversation's cache.

Such a side computation is a fork operation; summarization, compaction and sub-agents are typical cases. Prompt caching matches an exact prefix and is scoped to a model, so a fork that rebuilds `system`, `tools` or `model` with any difference misses the parent's cache entirely. The fork should copy all three verbatim and append its own content at the end:

```json
"model": "<parent's model>",
"tools": [...parent's tools, unchanged],
"system": [...parent's system, unchanged],
"messages": [
  ...history,
  {"role": "user", "content": "Condense the scenes written so far."}
]
```

The condensing instruction sits after the history, leaving the parent's prefix intact.